Ines was halfway through a payment-form fix when her editor window reloaded. She had been working with Claude in the Claude Code VS Code extension, in a separate copy of the repository, and she worried the conversation would come back pointed at her main checkout.

That separate copy is a git worktree: a working directory with its own files and branch that shares the repository's history. In the VS Code extension, reopening a worktree conversation puts it back in its worktree, and the same happens when the extension reopens it after a window reload. Two conditions apply: Claude Code must have created the worktree under `.claude/worktrees/`, and the worktree must still exist.

If Ines wants to browse those files in their own editor, she clicks **Open** or **Open worktree** on the worktree banner in the chat panel, which opens the worktree in a new VS Code window.